**Will every adaptive-thinking stream start with a thinking block?**

*My UI waits for a thinking block before rendering the answer. I call `claude-opus-5-6` through the Claude Messages API with `"type": "adaptive"` in the `thinking` parameter. Can I count on that block being there?*

You can't. With adaptive thinking, Claude Opus 5.6 determines whether to think, so a streamed response may contain no thinking block at all. The order is predictable when thinking does happen: the thinking block streams ahead of the text. In one sample response, thinking is at index 0 and text at index 1. Check the `type` of the content block in each `content_block_start` event instead of treating index 0 as thinking, and begin rendering the answer when a `text` block opens.